Sofia Petrenko looks after the alerting for her team's automation jobs. One job removes unused skills through the Claude API, and whenever it fails, the alert says only "request failed". She wants the alert to tell apart the known failure cases for this call.

Delete Skill (`DELETE /v1/skills/{skill_id}`, in the Claude API's beta reference) lists two error codes of its own, and both arrive with HTTP status 400:

- `claude_code_key_creator_not_member`
- `organization_on_hold`

Since the two share a status, the number 400 alone cannot tell Sofia which one occurred; she reads the code from `error.details.error_code` in the response body. These two are not the full list of possible failures, because any Claude API method can also return the general HTTP errors. Her alert names the two specific codes and keeps a fallback branch for everything else.